Launch is a week away for a property-management tool in which Claude updates tenant-notice templates, and the developer has tested only edits that succeed. Which failures deserve test cases?

The editing runs through Claude's text editor tool (`str_replace_based_edit_tool`), a client-side tool whose file operations the application implements. Four common errors should be covered, shown here with example messages:

- The file doesn't exist: "Error: File not found"
- `str_replace`, the exact-text replacement command, matches several places: "Error: Found 3 matches for replacement text. Please provide more context to make a unique match."
- `str_replace` matches nothing: "Error: No match found for replacement. Please check your text and try again."
- Permissions block the operation: "Error: Permission denied. Cannot write to file."

All four are handled the same way. The application puts the message in the `content` of a `tool_result` block, sets `"is_error": true`, and sends the block to Claude in a `user` message.